`model`, `product` and `context_window` became nullable in Claude Enterprise cost and usage reports on December 22, 2026. The change covers data from November 1, 2026 (UTC), which is earlier than the announcement itself. Both the Usage and Cost Analytics API and the Claude Enterprise Analytics API are affected. An integration that reads these reports has to be updated so that it accepts `null` in any of the three fields.